**I'm fairly new to Zoom development, and my impression is that AI Companion is just a tool that writes a recap after a call. Is that all it does?**

That undersells it. Auto-generated meeting summaries are one feature, but the AI Companion Integration guide in the Zoom plugin (in the partner-built folder of Anthropic's knowledge-work-plugins repository) names four more. By the guide's account, Zoom AI Companion also provides meeting transcripts, real-time transcription, smart recording highlights and conversation archives. The guide introduces these five items with the word "including", presenting them as examples of AI Companion's AI-powered features rather than as a closed list.